**Q: If someone violates the GPL v3.0 and the copyright holder sends a notice, is there any way to get the license back for good?**

Yes, under section 8 ("Termination") of the GNU General Public License v3.0, which the anthropics/skills repository reproduces in THIRD_PARTY_NOTICES.md for FFmpeg 7.0.2. The license from a particular copyright holder is reinstated permanently when three conditions all hold. The holder notifies the violator of the violation by some reasonable means. It is the first time the violator has received notice of violating the License, for any work, from that holder. Finally, the violator cures the violation prior to 30 days after receiving the notice. An earlier notice from the same holder, even about a different work, rules out this route.